**Q: npm commands for bumping the Zoom Meeting Web SDK?**

The package is `@zoom/meetingsdk`, and the SDK Upgrade Guide in the partner-built Zoom plugin (Anthropic's knowledge-work-plugins repository) gives three commands for it:

```bash
# Check current version
npm list @zoom/meetingsdk

# Update to latest
npm update @zoom/meetingsdk

# Or specific version
npm install @zoom/meetingsdk@2.18.0
```

`npm list` shows which version the project has now. After that you choose between the other two: the guide uses `npm update` to move to the latest version, or `npm install` with a version number to get one particular release, where 2.18.0 is the example. Before any upgrade, the guide says to check the official Zoom changelog at https://developers.zoom.us/changelog/.